**Demo script: showing Claude for commerce to a leadership team**

This run sheet uses the retail and telecom examples from the open-source Claude for commerce blueprint. Tell the audience up front that both run over fictional data.

**Part 1: retail storefront.** Describe a need to the shopping agent, the customer-facing assistant, and let it search the catalog, produce a shortlist, compare finalists, and recommend. Next, ask it to plan items for an event within a budget. Point out that products, comparisons, plans, order status, and the cart render as UI components in the conversation. In this example, search, comparison, plans, cart, checkout, and memory all use the built-in components.

**Part 2: retail merchant portal.** Open the daily digest, which gathers matters such as low stock, slow movers, and order exceptions. Show a staged restock and a staged listing fix. Ask the merchant agent why a metric moved, which segment drove it, and how pace compares with a comparable period. The retail example includes the analysis delegate over a SQL view. The delegate is optional, issues read-only queries, and works under a time and size budget.

**Part 3: telecom storefront.** Switch verticals to show account context and the plan matrix, then point to the fee disclosures, which are server-authored.

**Part 4: telecom merchant portal.** Review plan mix and a price move that states the lines affected. Regulated fees are protected here.

**If someone asks about ticketing:** the entertainment example handles fees too, with all-in fee disclosures for customers and fee-preserving price moves for merchants.